**Q: Once the claude-for-legal entity-compliance skill finds an overdue annual report, it submits the filing and fetches the good standing certificate for me, doesn't it?**

A: It does neither. The entity-compliance skill in Anthropic's corporate-legal plugin does not file anything. Its output is a tracker and a to-do list, and the filing itself is done by the attorney, outside counsel or the registered agent.

Good standing certificates are handled in a similar way. The skill does not pull them. It only tracks when certificates were last confirmed, and obtaining one is either a manual task or something done through the registered agent.